Getting developers to sign in to an LLM gateway from Claude Code with their company accounts takes two pieces in `managed-settings.json`. One is the gateway URL, which has to begin with `https` and is stored as the `ANTHROPIC_BASE_URL` variable in `env`. The other is the identity provider's details, which on Claude Code v2.1.347 or later go in the `inferenceIdpOidc` object:

```json
{
  "env": {
    "ANTHROPIC_BASE_URL": "https://llm-gateway.example.com"
  },
  "inferenceIdpOidc": {
    "clientId": "YOUR_CLIENT_ID",
    "issuer": "https://login.microsoftonline.com/YOUR_TENANT_ID/v2.0"
  }
}
```